Following a rebrand, designer Sofia must refresh the look of her agency's Zoom webinars: new wallpaper, new backgrounds and new name tags. A colleague also wants the polls and the survey revised through the same app.

Zoom's classic OAuth scopes `webinar:write` and `webinar:write:admin`, the named permissions for managing your own webinars or all users' webinars, cover that work. The listing comes from the Zoom plugin's classic scopes reference in Anthropic's knowledge-work-plugins repository.

What the scopes allow differs by item. Webinar polls can be created, updated and deleted, and so can branding name tags. A webinar survey can be updated and deleted. The branding wallpaper can be uploaded and deleted. Branding virtual backgrounds can be uploaded and deleted, and a default can be chosen with the API named Set webinar's default branding virtual background. Sofia's wallpaper change uses Upload a webinar's branding wallpaper.